Not every SDK call in a customer-owned storage setup gets its beta header for free. With Enterprise Frontier Safeguards (in beta on Claude Platform) and a Google Cloud Storage bucket, the gap is in the Admin API workspace requests, such as attach and detach, that set `inference_data_privacy`. There, the Python, TypeScript, C#, Go, Java, PHP, Ruby and Rust SDKs still send your credential and `anthropic-version`, but no EFS `anthropic-beta` header. Your code fills the gap by giving the SDK the value `efs-2026-10-01`.